**Hill-climbing on an eval: what it is and where it starts**

An eval is a fixed set of test cases, together with a way of scoring an application's outputs on them. Hill-climbing on an eval means improving a Claude-powered app step by step against that fixed measure. The `/claude-api hillclimb` command runs a guided workflow for this kind of work.

Hill-climbing comes after eval-building. It assumes that the developer can already measure the app and now wants one of the measured numbers to move. A team that has no eval yet is at the earlier stage, and it needs to build the measurement before a hill-climb makes sense.

Each round of the loop has the same shape. The eval is run, the failures are read, something in the codebase is changed, and the eval is run again. Rounds continue until the score stops moving or the budget has been spent.

Which number should move depends on the app. The usual goal is a higher quality score. Just as often, though, the quality is already acceptable and the aim is to bring cost or latency down while quality holds. Both kinds of goal use the same loop. Consider a support-ticket classifier built on the Claude API. One team may want more tickets labelled correctly, while another team with the same classifier may want each classification to return faster without the labels getting worse. Both teams run the eval, study what happened, make a change and measure again, and the difference lies in the number that each one is watching.